Mei-Ling has been told to promote her language school's autumn courses and to bring a plan to Monday's meeting. So far she has scattered notes: a guess at who to reach, a few slogans, and no dates or way of judging results.

For a plan like this, the Marketing plugin for Claude Cowork offers the `/campaign-plan` skill. It generates a full campaign brief with six parts: objectives, audience, messaging, channel strategy, content calendar, and success metrics. The content calendar supplies the schedule her notes lack, and the success metrics give her a way to measure the outcome.

Mei-Ling adds the Marketing plugin, which holds skills for content and campaign work, then describes the autumn campaign she needs planned, and the relevant skill runs. In an organization where an admin manages plugins, the plugin might not be available yet.